Generating a website with AI, including its design, its code and its written copy, is the job of a plugin in the Claude marketplace. According to the description in its listing, the site is ready in seconds and comes out professional, user-friendly and engaging. The plugin is powered by B12 and goes by the name B12 Website Generator, found at claude.com/marketplace/plugins/b12-website-generator.